**A recipe app with step photos and saved chat history**

A cooking assistant on the Claude Messages API retrieves recipes that include step-by-step photos, and it resends earlier turns with each request. The written steps can be handed to Claude as citable material, but the photos cannot travel inside that material, because only text is supported there. When the history is rebuilt, the retrieved recipes have to stay in user messages or in the tool results that returned them; moving them into an assistant turn gets the request rejected. Both restrictions belong to the `search_result` content block, the format for RAG (Retrieval-Augmented Generation) content that Claude attributes by source and title.